**Diagnosing a failed Claude Console login behind a firewall**

A login to Claude Console or claude.ai can break on a network that filters outgoing connections even after Anthropic's inbound ranges (`160.79.104.0/23`, `153.61.224.0/22`, `2607:6bc0::/48`) have been permitted. One possible cause is a browser check that sign-in loads from a host outside those ranges. The check comes from hCaptcha, and it loads once the network also allows `hcaptcha.com` and `*.hcaptcha.com`.